**Pull request description: add system card links to the Claude Sonnet rows of our model table**

*Summary.* Each Claude Sonnet row in our internal model comparison table now links to that model's system card, which is Anthropic's detailed documentation of the model. The links are written out literally.

*Links added.*

| Model | System card |
|---|---|
| Claude Sonnet 3.7 | https://www.anthropic.com/claude-3-7-sonnet-system-card |
| Claude Sonnet 4.6 | https://www.anthropic.com/claude-sonnet-4-6-system-card |
| Claude Sonnet 5 | https://www.anthropic.com/claude-sonnet-5-system-card |
| Claude Sonnet 5.5 | https://www.anthropic.com/document/claude-sonnet-5-5-system-card |
| Claude Sonnet 5.6 | https://www.anthropic.com/document/claude-opus-5-6-sonnet-5-6-system-card |

*Notes for reviewers.* Three rows may look like typos and are correct.

1. The Sonnet 3.7 address really reads "claude-3-7-sonnet". That card gives performance and safety details for Claude Sonnet 3.7.
2. Sonnet 5 and Sonnet 5.5 each have their own card, and only the 5.5 address contains `/document/`.
3. The Sonnet 5.6 link names Opus because one document, the Claude Opus 5.6 and Sonnet 5.6 System Card, covers both models. The Claude Opus 5.6 row will reuse this link. The pairing does not extend backward: Opus and Sonnet at versions 4.5, 4.6, 5 and 5.5 have separate cards.

*Follow-up.* The Opus rows come in a later change. Claude Opus 4.6 must not reuse the Sonnet 4.6 link, since its card is https://www.anthropic.com/claude-opus-4-6-system-card. Claude Opus 4.7 will point to https://www.anthropic.com/claude-opus-4-7-system-card and Claude Opus 4.8 to https://www.anthropic.com/claude-opus-4-8-system-card.